Re-attaching pages and repeating the same rules in every new conversation is what happens when a teacher adapts a whole unit with Claude one chat at a time. The repetition ends when the standards and the rules for each version are stored once and the unit's pages are kept beside them, so that a brief prompt yields the deck and handouts for any page. A Claude project provides this: the rules go in project instructions and the pages go in the project's files.